**Summaries read fine in spot checks: is that enough to ship?**

*I read five of Claude's lease summaries and they seemed right. Can I call the prompt done?*

Not on that evidence alone. A legal summarization prompt often needs testing and optimization before production, and readiness is judged through a systematic process that mixes quantitative and qualitative methods. Define your success criteria first, then build an empirical evaluation around them and use its results to optimize the prompt. Five metrics are worth considering: ROUGE scores (overlap with an expert's reference summary), BLEU scores (precision of matching phrases), contextual embedding similarity (closeness in meaning), LLM-based grading (a model such as Claude scoring against a rubric) and human evaluation by legal experts. These are candidates, so include the ones that suit your criteria.